Can autonomous agents be created somewhere other than the Claude API? Yes: three more platforms offer it, namely Claude Models on Google Cloud (Anthropic managed), Claude Platform on AWS and Amazon Bedrock. Counting the Claude API itself, that makes four supported platforms, each in beta. The feature that all four provide for this work is Claude Managed Agents.